**Server-side compaction at the default trigger (Python)**

The Claude Cookbook's pattern for server-side compaction, which summarizes older turns once a Claude API conversation gets long, passes three settings to `client.beta.messages.create` in the Python SDK: two betas, the compaction edit and prompt caching. No trigger is specified, so the default of 150K input tokens applies. `MODEL` and `messages` stand for your model ID and conversation.

```python
response = client.beta.messages.create(
    model=MODEL,
    max_tokens=2048,
    messages=messages,
    betas=["context-management-2025-06-27", "compact-2026-01-12"],
    context_management={"edits": [{"type": "compact_20260112"}]},
    cache_control={"type": "ephemeral"},
)
```